**Q: I hit Enter on reflex. Am I right that doing that in the Blast Radius pane refuses the command instead of running it?**

Yes. In the Blast Radius mod for Claude Code, which holds risky shell commands for a Proceed or Cancel decision, Cancel has the focus when the pane opens. Pressing Enter at that point refuses the command rather than running it.

Two related behaviours were added after an independent review before release. If an error occurs while the mod is holding a command, the command is refused. If holds overlap, they are queued, so the buttons always answer the command that is shown.